**The `web_fetch` URL rule in Claude Managed Agents**

`web_fetch` opens only URLs that have already appeared in the session. The tool runs on Anthropic's servers in Claude Managed Agents (beta), and this rule applies in addition to its other limits: the tool's own domain list, your organization's web fetch settings in the Claude Console, and, in a `limited` cloud environment, the environment's allowed hosts.